# Worked example: planning a local Microsoft 365 connector pilot

An IT administrator runs Claude Desktop on third-party inference and wants a pilot group to try Claude with Microsoft 365 starting tomorrow. She compares the setup work for the two available connectors.

The remote connector, hosted by Anthropic, calls for one desktop client app registration owned by her organization and tenant consent to Anthropic's connector app. It also requires allowlisting with Anthropic, a step of two to three business days, which would miss her date. The local connector, built into the desktop app, needs one dedicated public client app and no allowlisting with Anthropic. She picks the local connector.

That choice also settles where tokens live. The remote connector performs an on-behalf-of token exchange in Anthropic's infrastructure, whereas the local connector acquires tokens on each user's device and stores them there.

Her plan has five items:

1. Register the dedicated public client app in the organization's Microsoft Entra tenant.
2. Set up the local connector with the organization's `tenantId` and `clientId`.
3. Use `scope` and `toolPolicy` to choose what Claude can read and what it can write.
4. Choose how pilot users sign in with `microsoftAuthBroker`.
5. Review token storage and sign-out, including `continuousAccessEvaluation`, since the tokens are kept on the devices.

Once the pilot is running, she can audit the local connector's tool calls.